# Design note: commands for a repository assistant on the TypeScript Claude Agent SDK

The assistant answers questions about a codebase. It relies on commands, which are run by sending `/<name>` at the start of a prompt.

**Long investigations.** After a first `query()` has built history, we shrink it by continuing that conversation with `/compact`, and we log the `compact_boundary` system message that marks completion:

```typescript
import { query } from "@anthropic-ai/claude-agent-sdk";

for await (const message of query({
  prompt: "/compact",
  options: { continue: true, maxTurns: 1 }
})) {
  if (message.type === "system" && message.subtype === "compact_boundary") {
    console.log(message.compact_metadata.pre_tokens, message.compact_metadata.trigger);
  }
}
```

**Topic changes.** The chat front end uses streaming input mode, where many prompts share one connection. Its "new topic" button sends `/clear`, which resets the conversation so that later prompts carry no earlier history. The cleared conversation remains on disk, so we record its session ID and hand it to the `resume` option when a user wants it back. Batch jobs make one-shot calls and never send `/clear`. Each starts a new `query()`, whose context is already empty.

**New capabilities.** These are written as skills. A skill is a directory with a `SKILL.md` file made of YAML frontmatter and Markdown content, such as `.claude/skills/security-check/SKILL.md`. Reviewers check the `description` field closely, since Claude's decision to invoke the skill rests on it.

**Older command files.** The SDK reads custom command files from the project's `.claude/commands/` folder and from a developer's `~/.claude/commands/` folder. Those are the same project and personal scopes that apply to skills, so the files we already have need no relocation.